**`client.beta().skills().versions()` in the Anthropic Rust SDK**

`client.beta().skills().versions()` handles the versions of a skill on the beta side of the Anthropic Rust SDK. `create(VersionCreateParams)` sends `POST /v1/skills/{skill_id}/versions` and `retrieve(VersionRetrieveParams)` sends `GET /v1/skills/{skill_id}/versions/{version}`, and both return `BetaSkillVersion` when awaited. `list(VersionListParams)` sends `GET /v1/skills/{skill_id}/versions` and returns `Page<BetaSkillVersion>`. `delete(VersionDeleteParams)` sends `DELETE /v1/skills/{skill_id}/versions/{version}` and returns `BetaDeletedSkillVersion`.

```rust
// params: VersionCreateParams
client.beta().skills().versions().create(params).await
// returns BetaSkillVersion
```